**Q: For `--model` on skill-creator's `scripts.run_loop`, I'd expect it should be the same model the session is already running on. Correct?**

Correct. The skill-creator skill in Anthropic's claude-plugins-official repository tells Claude to pass the ID of the model powering the current session, taken from its system prompt. `scripts.run_loop` is the script that tests and rewrites a skill's description so that the skill triggers on the right prompts, and its documented command shows the argument as `--model <model-id-powering-this-session>`. The stated reason is that the triggering test then matches what the user actually experiences.